**Finding out why pre-warming Claude Code failed**

When a pre-warmed Claude Code subprocess doesn't get through spawning and its initialize handshake, a TypeScript Agent SDK application gets a rejected promise from `startup()` where it expected a `WarmQuery` handle. The reason may be attached to the error as a `startup_failure_reason` value. Since the property carrying it is untyped, reading it takes a cast. Its name is `startupFailureReason`, and it is available starting with Agent SDK v0.3.312.

```typescript
import { startup } from "@anthropic-ai/claude-agent-sdk";

const warm = await startup().catch((error: any) => {
  console.error("Startup failed:", error.startupFailureReason);
  throw error;
});
```